**Messages API async tools versus Managed Agents async tools**

*I've used async tools in the Messages API, where my code tells the model a call is still in progress and delivers the result afterwards. I assume I port that logic straight to Claude Managed Agents?*

Don't port it. The two share a name but are different features. In the Messages API, the job is yours: your code tells the model that a call is still running and sends its result later. With Managed Agents async tools, the server does that part. Each tool call in a Managed Agents session also gets at most one result, so a design that sends a "still running" placeholder as one result and the real output as a second doesn't fit there.